Three of the six tabs on a machine-shop quoting tool's monitoring page are always blank. The developer built one tab per kind of Claude traffic and suspects that the credentials lack some permission.

The blanks are expected. Each tab calls the Rate Limits API on Claude Platform with `group_type`, an optional query parameter that narrows a list response to a single category. The organization and workspace list endpoints both accept it, with six valid values: `model_group`, `batch`, `web_search`, `token_count`, `files`, and `skills`.

Requests for `token_count`, `files`, and `skills` are valid but always come back with an empty `data` list. Neither list endpoint returns limits for the Token Counting API, the Files API, or the Skills API. Different Admin API credentials won't fill those tabs, so the developer can remove them and keep `model_group`, `batch`, and `web_search`.